# How Claude Code reads a marketplace source

A plugin marketplace is a place that Claude Code installs plugins from. You register one from your shell with `claude plugin marketplace add <source> [options]`, which accepts a GitHub repository, a git URL, a hosted `marketplace.json`, or a local path, and records the marketplace in a settings file. The shape of the text you type as `<source>` determines the source type and the way Claude Code fetches the marketplace.

**GitHub shorthand.** The forms `owner/repo`, `owner/repo#ref`, and `owner/repo@ref` produce a `github` source. Claude Code clones the repository and pins it to `ref` if you supply one. Both the owner and the repo have to obey GitHub naming rules.

**Git addresses.** A `git` source comes from any of these:

- `user@host:path[.git][#ref]`, cloned over SSH
- an `http://` or `https://` URL that ends in `.git[#ref]` or contains `/_git/`, which covers Azure DevOps URLs
- `https://github.com/owner/repo` or `https://gitlab.com/namespace/project`, or their `http://` equivalents, cloned after Claude Code appends `.git`
- a `gitlab.com` URL with nested subgroups, such as `https://gitlab.com/group/subgroup/project`

**Other web addresses.** Every remaining `http://` or `https://` URL becomes a `url` source and is fetched as a `marketplace.json` file. A self-hosted git server's URL without `.git` falls into this group, so append `.git` when you want the repository cloned.

**Local paths.** A path written as `./path`, `../path`, `/path`, or `~/path` is read in place. It becomes a `directory` source when it points to a directory and a `file` source when it points to a `.json` file. Windows also accepts the `.\`, `..\`, and `C:\` forms.

```bash
claude plugin marketplace add acme/tools@main               # github, pinned to main
claude plugin marketplace add https://example.com/repo.git  # git
claude plugin marketplace add ./my-marketplace              # directory
```